Files in a member's personal plugin marketplace can be retrieved over the API even when an administrator cannot see them in claude.ai's admin settings. No single scope is reserved for this; every read scope accepted for archive downloads allows it, namely `read:plugins` and `read:org_audit` on an Admin API key, and `read:compliance_org_data` on a Compliance Access Key while the Compliance API is on. The call involved is Download Plugin Version Archive in the Claude Enterprise Plugins API.